**Q: We'd like our onboarding script to invite new hires to Claude Enterprise. Can it also check on an invitation later, and cancel one sent to the wrong person?**

It can do all three through the Admin API's invite endpoints:

```
POST   /v1/organizations/invites
GET    /v1/organizations/invites
GET    /v1/organizations/invites/{invite_id}
DELETE /v1/organizations/invites/{invite_id}
```

The `POST` invites a person to the organization and sends an invitation email. The two `GET` calls track status, either across the list of invites or for a single one. `DELETE` withdraws an invite before it has been accepted, which handles your wrong-recipient case as long as they haven't joined yet. For Claude Enterprise (claude.ai), give the script an Enterprise Admin API key with `write:members` for sending and withdrawing, and `read:members` for the status checks.